**Q: How does a process change like MCP's SEP-1850 have a "reference implementation"? Also, is there a finished example I can model my proposal on?**

A: For SEP-1850, the Model Context Protocol process proposal created 2025-11-20, the implementation was written instructions. Pull request #1850 put the canonical instructions for SEPs (MCP proposals) into two files in the repository: `seps/README.md`, the concise reference, and `docs/community/sep-guidelines.mdx`, the contributor-facing instructions. The process was updated to the pull request workflow with status managed via labels.

As for an example, the SEP-1850 document itself serves as a sample of the new format. It has Final status and is preserved as a historical record, so it won't show changes made after finalization.